**`appendOfflineAccess` in `inferenceGatewayOidc` (Claude Desktop on 3P)**

`appendOfflineAccess` is a boolean, `true` by default, in the deprecated but working `inferenceGatewayOidc` object of Claude Desktop on third-party (3P). In access-token mode (`bearerTokenType` set to `access_token`), it adds `offline_access` to the scopes so that the identity provider returns a refresh token for silent refresh. Turn it off only if your authorization server rejects `offline_access` as an unknown scope. After turning it off, add the server's own refresh-token scope to `scopes`.